**Q: I believe the StoreConnect Agent Skills plugin has a skill for reloadable storefront components that keep their state. Correct?**

Yes. In the StoreConnect Agent Skills plugin, listed in the Claude marketplace, the `storeconnect-components` skill handles StoreConnect's reloadable Liquid components and storefront interactivity. Two Liquid template tags are named in its description:

```liquid
{% component %}
{% context %}
```

The skill treats the `{% component %}` tag together with its reload events. For `{% context %}`, the subject is state that survives a reload, which is the behavior you have in mind. Lazy and deferred rendering is also among the skill's topics.